**Rough cost of summarizing 1,000 long agreements**

*My manager wants a ballpark for running about a thousand long subleases through the Claude API. What would that come to on a big model versus a small one?*

Anthropic estimates this for 1,000 sublease agreements of 300,000 characters each, which is 108,000 input tokens per agreement:

| | Claude Opus 5.5 | Claude Haiku 5.5 |
| --- | --- | --- |
| Input cost | $432.00 USD | $54.00 USD |
| Output cost | $124.00 USD | $7.75 USD |
| Total | $556.00 USD | $61.75 USD |

The Claude Haiku 5.5 column uses that model's long-prompt prices, the higher rates for prompts over 100,000 tokens, because every one of these prompts exceeds that length. Output length varies by document and by run, so present the totals as estimates.